**Q: Beehiiv plugin for Claude: what's in it?**

A: The marketplace listing for the Beehiiv plugin, which works with the beehiiv newsletter, podcast and community platform, shows six items under "What's included":

- `audit-website` runs a read-only, scored audit of a beehiiv website.
- `automation-dropoff` finds where subscribers disengage from or leave an automation.
- `brand-newsletter` matches the post theme, post template theme and footer to a publication's brand.
- `build-segment` turns an audience description into a subscriber segment.
- `design-website` gives a beehiiv website a distinctive look.
- `draft-post` writes a new post draft in the publication's own voice.

Two of the six concern the website, two concern subscribers, and two concern the posts themselves.